**My MCP server signs its Events webhooks with ed25519. Where do I publish the public keys so the Inspector picks them up?**

Put them in the server's Server Card, under this path:

```
extensionsInfo["io.modelcontextprotocol/events"].webhooks
```

Each delivery then carries its ed25519 signature as a `v1a,` signature. In the Events tab of the MCP Inspector web client, choose **Use the Inspector's receiver**, and the subscribe form shows the keys by `kid`, plus any egress IP ranges.

That happens only when the card is trusted, meaning it came over HTTPS from the remote URL's own origin with no cross-origin redirect. Otherwise the form says why the keys aren't used. The `v1a,` check is informational: the `v1,` HMAC over the Inspector's secret stays the authority, and egress ranges aren't enforced.